# Decision guide: from log output to next step on a Claude Enterprise MCP tunnel

An MCP tunnel in Claude Enterprise has two logs to interpret. The `tunnel-client` log covers the connection to Anthropic, and the `mcp-proxy` log covers the TLS handshake and routing to your MCP server. This guide applies to research preview tunnels only from release 3.0.0.

**After searching the tunnel client's log for `relay authenticated` and `at capacity`:**

| Observation | Next step |
|---|---|
| Nothing in the first seconds | Repeat the search. |
| No `relay authenticated` after repeating | Go to "The tunnel client never connects." |
| A route name isn't listed | Add the route. |
| `at capacity` | Go to "The tunnel is at capacity," unless the line is older and its Helm pod shows `2/2`. |
| A Helm pod stays below `2/2` | Go to "A rollout doesn't finish." |

**After reading the proxy's log for a tool call:**

A `request completed` line carries the connector's hostname in `request_host` and your server's response in `status`.

| Observation | Meaning |
|---|---|
| `200` or `202` at request time | The tunnel works. |
| `401` ahead of sign-in | This is expected. |
| `404` | The connector URL may have a wrong path. |
| `421` or a redirect | The proxy error cases cover it. |
| `tls handshake failed` or `refused inner TLS handshake` | The handshake between Anthropic and the proxy failed. |

Any status for the call outside the working and expected ones, or the absence of a line, means you need to locate the point of failure.